Who stores an agent's session transcripts marks the dividing line for zero data retention on Claude Platform's agent product. In the standard setup the resource keeps state, and transcripts stay in place until the customer removes them, so Anthropic's legacy zero data retention arrangement (Legacy ZDR) does not apply. When the customer holds the transcripts in its own storage, that exclusion has an exception. The first case is Claude Managed Agents, and the second is self-hosted Claude Managed Agents.